**Can Claude give me an actual spreadsheet file, or only a table in the chat?**

It can give you the file. With the code execution and file creation feature, Claude runs code inside your conversation and produces a real document from a plain-language request. Four formats are supported: Excel spreadsheets (.xlsx), PowerPoint presentations (.pptx), Word documents (.docx) and PDF files. Describe what you want in ordinary words, and Claude generates it. Once the file exists, you have two ways to keep it: download it straight from the conversation, or save it directly to Google Drive. There is no need to copy a chat table into Excel yourself.